**Q: We set up federated agent access in Claude Tag and it works in our team channel, but when I DM Claude directly it can't reach anything. Is something misconfigured?**

Probably not. Federated connections in Claude Tag (gateways, AWS roles, Google Cloud identities, and authorization servers) are available to Claude in Slack channels, where it acts under your organization's agent identity. A one-to-one direct message from a member who has connected a Claude account works differently: it runs on that individual's own claude.ai account, so the federated connections aren't available in that conversation. If you have connected your Claude account and want Claude to use a federated connection, make the request in a Slack channel where the connection's bundle applies.